**What is `anthropic-workspace-id`, and does my Rust program need to send it?**

It's a request header whose value is a workspace ID. Whether you set it depends on the kind of API key your program uses with the Anthropic Rust SDK (in beta). If the key is a personal key or a service account key that is scoped to the organization, set the workspace ID in the `anthropic-workspace-id` header on your Claude API requests. The Rust SDK has a per-request option for selecting the workspace, so the choice can be made for each call. Check your key's type and scope first, since that instruction applies to organization-scoped personal and service account keys.